**Q: Three charts requested, two in the listing. Did my Claude Managed Agents session lose one? I call the C# SDK straight after the idle event.**

Quite possibly nothing is lost. The idle status event doesn't promise that every output file is already listed, since files can take a few seconds to show up after a session goes idle. When a file that you expect is missing, wait briefly and repeat the same call:

```csharp
var files = await client.Beta.Files.List(new() { ScopeID = session.ID, Betas = ["managed-agents-2026-04-01"] });
```

Treat the first listing as possibly incomplete and retry before reporting a failure. This listing covers what the agent wrote to `/mnt/session/outputs/`, so the third chart needs to have been saved there.